**The error `Because there are no versions of <package>`**

`Because there are no versions of <package>` can appear while installing tau2-bench in an environment that proxies PyPI, which is common in corporate setups. If the package clearly exists on public PyPI, the private mirror is blocking it, according to the τ-bench setup guide of Anthropic's "Picking the Right Model" workshop. The blocked package often sits in an unused extra, usually `voice`, with `aws-sdk-bedrock-runtime` and `livekit-agents` as examples. In that case the fastest fix is to delete the whole extra block from `pyproject.toml` and remove it from the `all = [...]` meta-extra.